**The server certificate in a Claude Enterprise MCP tunnel**

An MCP tunnel in Claude Enterprise has a set of rules for its server certificate, and those rules bind you only when you are the one who issues that certificate. In that case you provide two files: `tls.crt`, the certificate, and `tls.key`, its key. Both are PEM-encoded.

The first group of rules concerns the issuer, meaning the certificate authority (CA) that signed the certificate. The signature must come directly from a CA that is active on the tunnel. A CA counts as active when it has been added to the tunnel and has been neither revoked nor allowed to expire. The server certificate has dates of its own, and it must be within that validity period.

Two extensions tie the certificate to its issuer. The CA carries a `SubjectKeyIdentifier`. The server certificate must carry an `AuthorityKeyIdentifier` whose value matches it. A third extension, `ExtendedKeyUsage`, is optional, but a certificate that has it must list `serverAuth`.

The key in `tls.key` may be RSA of at least 2,048 bits, or ECDSA on one of three named curves: P-256, P-384, or P-521. It must not be protected by a passphrase.

Names are the last group. Each route on the tunnel has a hostname, and the certificate's Subject Alternative Name must cover those hostnames in one of two ways. It can hold a DNS name for each route's hostname, or it can hold the single wildcard `*.<your-tunnel-domain>`, which covers all routes.